A space or any of seven characters (`?`, `#`, `$`, `,`, `|`, `^`, `!`) makes a path suffix invalid in a Claude Managed Agents search filter. A clean suffix such as `/blog` after `example.com` passes, but the provider treats the entry as a URL pattern, which is why a hostname alone is the recommended form. Paths are a feature of `web_search` entries only. In the `allowed_domains` or `blocked_domains` list of `web_fetch`, the same `example.com/blog` is refused.